**Q: Does resuming give context editing a fresh pass over the conversation?**

I'm fairly new to the Claude API. I have context editing on, along with Resumable Messages, and I figured each resuming request would be another chance for new edits to happen.

**A:** Generally it isn't. In Resumable Messages (beta, header `resumption-2026-10-08`), a paused response can return a resumption token whose `type` is `available`. A request carrying such a token applies again the edits that context editing made earlier. New edits happen in that request only under one condition: after a server tool result, meaning the output of a tool call that the API itself runs. If no server tool result arrives, the resumed request works with the repeated earlier edits and adds none.